Questions about employees, their earnings, their home addresses, rehires or compensation map by name onto a group of tools available to Claude. Employees themselves are covered by `list_employees` and `get_employee`, and home addresses by `list_employee_home_addresses` and `get_employee_home_address`. The remaining topics have one tool each: `get_employee_earnings_summary`, `get_employee_rehire` and `get_compensation`. These tools are part of the Gusto plugin in the Claude marketplace, which links Claude to a user's Gusto account.